**Best way to chunk an article so citations are precise?**

*We load whole help articles as a single text block per `search_result` in the Claude Messages API, and every citation returns the entire article.*

Divide the article across several text blocks in the result's `content` array. Citations point to slices of whole blocks, so on supported models such as `claude-opus-5-6`, block size sets how narrow a citation can be:

```json
{
  "type": "search_result",
  "source": "kb://article-1234",
  "title": "Account Help",
  "content": [
    { "type": "text", "text": "Sign-up: Create an account from the home page." },
    { "type": "text", "text": "Keys: Generate an API key from the dashboard." }
  ],
  "citations": { "enabled": true }
}
```

A citation of the keys block alone has `start_block_index` 1 and `end_block_index` 2, and its `cited_text` contains only that block. Each block's `text` must be a non-empty string.